**Q: My agent generated an MCP App project with the create-mcp-app skill. How do I start it? I'm in PowerShell, and my coworker is on a Mac.**

Install dependencies, build, then serve. The three steps are the same on both systems, and only the separator differs. In Windows PowerShell:

```powershell
npm install; npm run build; npm run serve
```

On macOS or Linux:

```bash
npm install && npm run build && npm run serve
```

You may need to change into the app folder first, so check which directory you're in before running anything. Both machines need Node.js 20 or higher, the minimum for building MCP Apps, which are interactive UI applications for the Model Context Protocol.